**I keep attaching my team's style guide every time I start a new conversation with Claude, and it's getting old. Can I put it somewhere once?**

Yes, put it in a project. Claude gives you two destinations for an uploaded file: an individual chat, or the Files section of a project. A file in a project's Files section serves as a persistent reference across conversations, which is what you want for a style guide you consult repeatedly. Upload it to the project's Files section rather than attaching it chat by chat. Uploading to an individual chat still suits a file you need for just that one conversation.